**A teammate says preserved thinking is only a Fable and Mythos thing, so our Sonnet and Haiku services can keep editing history. True?**

Your teammate's list is too short. Preserved thinking is the Claude API check that requires a replayed `thinking` block's `signature` to match the conversation that produced it. Today it covers these models:

- Claude Fable 5.2 and Claude Fable 5.1
- Claude Mythos 5.2 and Claude Mythos 5.1
- Opus 5.5 and later
- Sonnet 5.5 and later
- Claude Haiku 5.5

If your services call Sonnet 5.5 or later, or Claude Haiku 5.5, they need the same discipline as the Fable ones. Make their history append-only, meaning that each request adds to the end and leaves the `system` prompt, the set of `tools` and earlier messages as they were sent.